# Worked example: a Monday Slack summary from Claude

Priya has a Pro plan, has connected Slack to Claude, and wants a recap of her team's channels every week. Scheduled tasks in Claude Cowork suit this, since they can use connected tools along with skills and installed plugins. Daily briefings from Slack or Gmail, weekly reports from Google Drive or spreadsheets, recurring research, folder cleanup, and standup summaries are other frequent uses.

**The request.** In an ordinary conversation she states the work and how often it should run:

> Every Monday at 9 AM, summarize last week's messages in my team's Slack channels.

Claude may ask about details first. If it asks for confirmation, she reviews the task name, the schedule, and the instructions, then selects **Schedule**. A new summary arrives each Monday. Had her message box shown **Chat** and **Cowork** (the legacy interface), she would have gone to **Scheduled** in the left sidebar and chosen **New task > Create with Claude**.

**The approval mode.** Tasks created by Claude begin in Auto, provided the organization allows it. The October 1 changelog reported that runs of such tasks used tools without asking first. Priya can move to Manual by editing the task. The legacy interface labels these modes **Automatically approve** and **Manually approve**.

**The connector check.** Before scheduling, Priya looks at the Slack connector tools the task needs. Any tool she has marked **Always ask** could leave a run waiting for her answer, or finishing without that tool. The same holds for a tool that an organization requires approval for, and a member can't allow such a tool for all scheduled runs.